**`session.status_idle` and `session.status_terminated` as exit conditions**

`session.status_terminated` and `session.status_idle` are the two Claude Managed Agents stream events that tell a driving loop when to stop. A termination event ends the loop outright. An idle event ends it when `stop_reason.type` is anything other than `requires_action`, such as `end_turn` or `retries_exhausted`. The `run_gate_loop` function in the Claude Cookbook's MongoDB Atlas fraud-review example (Python SDK) ignores idle events that carry no `stop_reason`.

```python
for ev in stream:
    if ev.type == "session.status_idle":
        stop = getattr(ev, "stop_reason", None)
        if stop is None:
            continue
        if stop.type != "requires_action":
            break
    elif ev.type == "session.status_terminated":
        break
```